Ground rule six of `/claude-api latency-optimize`, the claude-api skill's workflow for shortening Claude API waits, covers reporting. Each result states three things at once: seconds, quality and cost. The rule has an extra clause for results that depend on paying more. Beside such a result, the report shows what the changes that add no cost in dollars deliver on their own, so the paid and unpaid outcomes appear together.